**Thinking titles as an alternative to summaries**

Thinking titles are brief streamed lines that state what the model is working on. Claude Sonnet 5.6 can produce them when a request uses this setting:

```text
display: "titles"
```

Their purpose is to let an interface show progress. Titles take the place of the thinking summary, so they are a substitute for the output of `display: "summarized"`, not an addition to it. The feature is in beta, and it is available on Claude 4 and later models.